An inventory taken after a `limited` cloud sandbox is migrated in Claude Managed Agents (beta) can still list keys with two kinds of owner: the organization running the session, and organizations added under **Trusted organizations for sandboxes** in the Claude Console. The migration steps leave both kinds in place. For either owner, the work left over is to relocate the Claude API calls that sandbox code still makes and to take the keys away, including keys held in a vault. That work is the separate job of removing the session organization's keys, and it covers trusted organizations' keys equally.